**Finding the member behind a Claude Academy enrollment**

Code that reports who took a course should look at the kind of actor first and read values such as `email_address` or `user_id` only afterward, because more kinds can be added. A member appears with `"type": "user_actor"`, in an object named `BetaAcademyEnrollmentUserActor`. That object sits in the `actor` field of each `BetaAcademyEnrollment` returned by the Claude API's beta List Academy Enrollments endpoint, `GET /v1/organizations/academy/enrollments`. Only Claude Enterprise organizations have this endpoint, and it is unavailable to Claude Platform (Claude Console) organizations or with HIPAA readiness enabled.